**Q: I thought the only lookup tool in Contentsquare's Claude plugin was one for searching segments. Is there nothing for goals or projects?**

There is more than segment search. The Contentsquare plugin in the Claude marketplace lists three search tools: `searchMappings`, `searchGoals` and `searchSegments`, so goals and mappings each have a search tool of their own. For projects, the plugin lists a tool called `list-projects`, the one name in the set written with a hyphen instead of camel case. It also lists `getPageGroupsForMapping`, whose name ties page groups to a mapping. Those five tools are among the 21 that Contentsquare's listing shows for the plugin.